**Q: We're moving our live Claude Linked billing app's homepage to a new domain. If I click Save changes, is it instantly committed?**

Not yet. On a live app, **Save changes** opens a dialog box before anything is saved. The flow in the Claude Console is:

1. Edit the homepage or name on the **Appearance** tab, or redirect URIs on the **Settings** tab.
2. Click **Save changes**.
3. If **Prove your domain** appears, handle each named domain one at a time: add its DNS TXT record, click **Check**, and once it reads **Proven**, click **Next domain** or **Continue**.
4. Click **Save and send** to save the change and send it to review.

New connections are then limited to test users until Anthropic approves. With invoiced billing, no review starts. Linked billing is a Claude Platform OAuth beta feature.